**Qualified Health**

Qualified Health is a healthcare-native AI platform. It identifies patients who qualify for life-saving treatments and improved evidence-based management but who would otherwise go undetected. Anthropic's customer case study describes its work with the University of Texas System (UT System), one of the largest public university systems in the United States. The UT System's health institutions serve patients across Texas, and the two organizations use Claude to find patients who need care.